**Q: Since Claude Desktop falls back to older preinstalled copies on SSH hosts, is there any harm in taking my time with host upgrades?**

There are two risks. Until you install a new Claude Desktop release's remote server and Claude Code on a host, that host can lack fixes that your devices already have, security fixes included. Sessions that still connect don't show that the host is current.

The fallback can also end with a single release. A release with an urgent fix can stop accepting older copies, and a device that finds no accepted version of both programs can't connect to the host or reach work running there. Install such a release's programs at once.